**Breaking down the cost of work by your own label**

To find out what work in Claude Desktop on third-party (3P) costs, split by a label of its own choosing, an organization defines a tag and views cost by that tag. The capability belongs to the telemetry that the app exports to the organization's own OpenTelemetry collector. It is called Tags, and its status is beta.